Checking for conflicts stays with the practitioner or the firm when they use the commercial-legal plugin from anthropics/claude-for-legal. The intake that opens a matter records whatever the user declares and performs no check of its own. Retention policy likewise falls outside the tool: a closed matter is moved to an archive and is not deleted, and nothing enforces how long it is kept. Both limits are stated by the matter-workspace skill, invoked as `/commercial-legal:matter-workspace`.